**Am I right that Video SDK sessions send a different start event and ID field than meetings do in Zoom RTMS?**

Yes, both differ. According to the zoom-rtms skill in the Zoom plugin of the anthropics/knowledge-work-plugins repository, Zoom Realtime Media Streams (RTMS) for Zoom Video SDK uses the webhook event `session.rtms_started`, where Zoom Meetings use `meeting.rtms_started`. The Video SDK payload identifies the session with `session_id` rather than `meeting_uuid`.

A webhook handler written for meetings therefore needs to listen for the session event and read `session_id` when it serves Video SDK sessions. The skill directs readers to `references/webhooks.md` for the payload details.